# Risk register: certificate causes of failed requests on an MCP tunnel

This register covers a Claude Enterprise MCP tunnel on which you issue the server certificate from your own certificate authority (CA).

| Risk | Why requests fail | Control |
|---|---|---|
| Server certificate expires | No job renews a certificate that you issued | Track the expiry date and renew before it |
| Certificate deployed before its CA is added | The CA must be active on the tunnel | Add the CA first: print the `ca.crt` fingerprint, have an Owner add the certificate, compare fingerprints, wait 1 minute |
| Wrong CA row revoked | Revoking a CA in use breaks requests | On a fingerprint mismatch, revoke only the row just added, then add the file again |
| Untrusted certificate deployed | The tunnel doesn't trust it, and the proxy can't detect that | Check each certificate before deployment |
| CA revoked or expired since it was added | The CA is no longer active | Have an Owner look it up, and replace it |

The untrusted certificate is hard to spot because the tunnel stack still looks healthy. The pre-deployment check therefore starts with the CA's status and only then tests the certificate and key with OpenSSL 3. Those tests compare local files alone, so an Owner must find the SHA-256 fingerprint of `ca.crt` under **Certificates** on the tunnel's page. The lookup may be skipped only when the CA was added earlier in the same task, and a CA that was never added gets added.

The 1-minute wait exists because a new CA can take time to apply. The mismatch control compares the full fingerprint from the new row with the local value.

When the setup component issues the server certificate, the control is to check that renewal runs.